**Worked Example: Checking Field Stations for Claude Access**

A marine research network has stations in the Pacific, the Caribbean and Africa, and its coordinator needs to know where staff can access Claude. The method is to compare each station's country with Claude's supported locations.

**Step 1: Pacific stations in Palau and Tonga.** Oceania has fifteen supported locations. Australia, New Zealand and Papua New Guinea are the largest. The rest are Fiji, Kiribati, the Mariana Islands, the Marshall Islands, Micronesia, Nauru, Palau, Samoa, the Solomon Islands, Tonga, Tuvalu and Vanuatu. Both stations match.

**Step 2: Caribbean stations in Grenada and Saint Lucia.** Claude can be accessed in both. Other Caribbean locations with access are Antigua and Barbuda, the Bahamas, Barbados, Dominica, the Dominican Republic, Haiti, Jamaica, Saint Kitts and Nevis, Saint Vincent and the Grenadines, and Trinidad and Tobago, so a later station in Barbados would also qualify.

**Step 3: African stations in Seychelles and Tanzania.** Central and East Africa include five supported island countries: Comoros, Madagascar, Mauritius, São Tomé and Príncipe, and Seychelles. The other eleven are Burundi, Cameroon, Chad, Congo (Brazzaville), Djibouti, Equatorial Guinea, Gabon, Kenya, Rwanda, Tanzania and Uganda. Each station's country is present.

**Result.** All six stations, in Palau, Tonga, Grenada, Saint Lucia, Seychelles and Tanzania, are in places where Claude is accessible.